The chief technology officer of a bicycle brand wants one sentence for a slide: "No unapproved file can reach Claude." The developer who built the company's upload-screening server is asked to sign off on it.

That sentence promises more than the platform does. The server receives file checks, an Inference hooks feature in beta for Claude Enterprise that lets an organization's AI security server allow or deny files uploaded on claude.ai. A file check isn't a hard boundary. It covers some uploads on claude.ai, and it doesn't cover every Claude product or every way that content reaches Claude. A member who sets out to get around it can do so, and any upload type that Anthropic doesn't list as covered might not be checked.

An accurate slide would say that covered claude.ai uploads, such as most chat attachments, are screened before they're stored.